A partner setting up her firm's files asks how she can mark one case as more sensitive than the rest and write down who is allowed to look at it.

The `matter-workspace` skill in the litigation-legal plugin (Anthropic's claude-for-legal repository) records one of three confidentiality levels for every matter at intake: standard, heightened or clean-team. Heightened prompts extra care in cross-matter settings, meaning situations where work might draw on more than one matter's folder.

For heightened or clean-team matters, the `matter.md` template provides a section for the details:

```markdown
## Notes on confidentiality

[If heightened or clean-team, describe why. Who may see matter files. Whether cross-matter context is permissible even if globally on.]
```

There she states why the level applies, names who may see the files, and says whether reading across matters is allowed for this one even when the practice-wide setting is on.